**Structure of Anthropic's sample prompt to minimize overengineering**

Anthropic's sample prompt to minimize overengineering counters the tendency of Claude Opus 4.5 and Claude Opus 4.6 to build more than requested. It starts with a general directive:

```text
Avoid over-engineering. Only make changes that are directly requested or clearly
necessary. Keep solutions simple and focused:
```

Four groups of rules follow that opening, labeled Scope, Documentation, Defensive coding, and Abstractions. Each group narrows the general directive to one kind of unneeded addition.